Fit score, Signal score and Reachability score are three columns in the XLSX prospect list built by the lead-finder skill in Anthropic's Small Business plugin. Each runs from 0 to 10, and a Total score column sits alongside them. The skill's output template gives Claude three formatting instructions for the spreadsheet: freeze the header row, sort by total score descending, and format scores as numbers, not text.